A new run can stay silent about a flaw and still have it counted against the pull request. If an earlier run left a comment on the flaw and the new run does not find it fixed, it can keep its original severity until the commented lines are changed and that code drops out of the diff. Flaws that the review's agents consider to predate the pull request do not cause a failure on their own. Both rules belong to the pull request review job of the Claude Security plugin for Claude Code in GitHub Actions.